`messages` and the application's display need opposite handling after a fallback in Resumable Messages, a Claude API beta. When another model takes over a refused turn, it restarts refused text that no tool result followed, writing it after the `fallback` block that marks the takeover. The earlier copy of that text should come off the display. It must stay in `messages`, the conversation array that the application sends to the API on later requests.